# Design note: which Claude for M365 identifiers cross system boundaries

An organization that sends Claude for M365 traces (Excel, PowerPoint, Word, Outlook) to its own OpenTelemetry collector may want to link them to other logs. The need is sharpest where people sign in with neither a Claude account nor a Claude for Government sign-in, because in that case the spans carry no name for the user. Three identifiers look like candidates for a link, and only one of them works.

**`session.id`, a span attribute.** It groups the spans of one session inside the collector's data. The add-in does not pass it to the model provider, the gateway, the bootstrap endpoint, or the identity provider. None of those services can log a value they never receive, so `session.id` is not a join key for them.

**`session_id`, a key inside `metadata.user_id`.** This one travels with the chat's model requests. It holds an ID that the add-in keeps for each saved chat. Despite the nearly identical name, its value is different from the `session.id` on spans, so matching the two finds nothing.

**`request_id`, an attribute on `agent.stream` spans.** On a completed span it has the same value as the message `id` in the model's response. The add-in receives responses as a stream, and the `id` is delivered early, in the `message_start` event.

A logging design should therefore have the gateway, or the cloud provider in a direct connection, record the `id` from `message_start` and identify each user. Both conditions are needed before a match leads to a person, and one gateway token shared by all users does not supply the identity by itself.